During a review of `claude.ai/admin-settings/roles`, an IT administrator named Greta finds a role she never built by hand. Its name starts with "Channel managers" and ends with a Slack channel's name and ID.

The role came from Claude Tag. On the Enterprise plan, channel managers, the members who set up Claude in specific channels without the Owner role, are built on custom roles. Adding the first manager to a channel creates a custom role for it, named **Channel managers** plus the channel's name and ID, carrying the **Claude Tag channel setup** permission.

A custom role works only for members on the **Custom roles** access level, so Greta checks each manager's level. She leaves the role itself as it was created, with that single permission and its channel assignment.